# Troubleshooting: Why an Anthropic Terraform Provider Run Stopped

The Anthropic Terraform provider (public beta) halts a run in several situations. Match the symptom to a cause below.

**The message is `Resource belongs to another organization`.** Someone changed `organization_id`, the UUID of the managed organization, together with the credentials, so that both point to another organization. This safeguard has three gaps. The provider can't make the check when `organization_id` is `unchecked`, for RBAC groups and their members, or for a resource that an earlier version created and nothing has updated since. In those cases Terraform can plan to create the resource again in the new organization.

**The message is `Cannot tell whether the resource exists`.** This one occurs with `platform = "bedrock"`, which manages Claude Managed Agents on Amazon Bedrock. Either the AWS account doesn't have Claude Managed Agents in `aws_region`, or the project doesn't exist. A run that reads or deletes a resource then stops, and the resource stays in state.

**A Bedrock run stops over credentials.** Two causes are possible. The credentials, taken from the AWS default credential chain or `aws_profile`, may belong to another account. Alternatively, `AWS_BEARER_TOKEN_BEDROCK` may be set. Unset it, because Claude Managed Agents doesn't accept an Amazon Bedrock API key.

**The workspace doesn't match.** When `workspace_id` names one workspace and the credentials are for another, the provider stops. An API key that isn't scoped to a workspace acts in the workspace that `workspace_id` gives. For any other organization-level credential, leave the argument out.